If the package registry a developer uses to distribute a Model Context Protocol (MCP) server is not yet supported, and the developer wants to build that support, the step to take is opening an issue on the modelcontextprotocol/registry repository on GitHub. Community demand is what may lead to more package registries being supported over time by the MCP Registry, the preview service whose metadata points to packages on hosts such as npm.